**Turning off MCP tool search in the desktop Code tab**

MCP tools can remain deferred in the desktop app's Code tab even after you try to shut tool search down with `CLAUDE_CODE_DISABLE_EXPERIMENTAL_BETAS`. This can happen when you set that variable yourself and are signed in to the app with a Claude account, although outside the Code tab the same variable keeps the feature off. To get Claude Code to stop deferring MCP tools there, add `ENABLE_TOOL_SEARCH` with the value `false` as well.